**I've written shell for years and planned to use `sed -i` to change a field in my Claude Code plugin's settings file. That's fine, isn't it?**

The plugin-dev toolkit's plugin-settings reference advises against it. It lists in-place `sed -i` as an anti-pattern, because the file can be corrupted if the process is interrupted. The recommended approach for a `.claude/plugin-name.local.md` file is an atomic update: write the edited content to a temp file, then move that file over the original.

```bash
TEMP_FILE="${FILE}.tmp.$$"
sed "s/^field: .*/field: $NEW_VALUE/" "$FILE" > "$TEMP_FILE"
mv "$TEMP_FILE" "$FILE"
```

`$FILE` is the settings file, `field` stands for the frontmatter key being changed, and `$NEW_VALUE` is its new value. The ralph-loop plugin increments its `iteration` counter this way.